`spreadsheet-analysis` and `pdf-processing` are noun-phrase names for Agent Skills, while `analyze-spreadsheets` and `process-pdfs` are action-oriented names. A noun phrase labels the subject and the kind of work, and an action-oriented name leads with the plain verb. Anthropic's Skill authoring guidance suggests gerund form (verb + -ing, as in `analyzing-spreadsheets`) and accepts both of these patterns as alternatives. Whichever is chosen, the `name` field in `SKILL.md` still takes only lowercase letters, numbers and hyphens, and the pattern should stay consistent within a Skill collection.